Searching a research Library, seeing what research is scheduled next and getting added to upcoming forums are three tasks that an investor can carry out from Claude, within the limits of subscription entitlements. The Claude Marketplace plugin that offers them is BWG Global Research. According to BWG, the Library, the upcoming research schedule and the forums are available through the plugin based on those entitlements.